**The reference map**

The reference map is state that your executor (the application code running browser calls) keeps for Claude's browser use tool (`browser_toolset_20260801`). The executor assigns each reference, such as `ref_1`, and links it to an accessibility-node ID, a stored selector or an equivalent handle. A reference belongs to the tab that produced it and remains valid until that tab navigates or its DOM changes materially. Leave issued numbers unchanged until the tab navigates, because renumbering silently invalidates references that Claude is still holding.